**Getting MCP server-building skills into Claude Code**

A Claude Code user who wants the agent guided through Model Context Protocol (MCP) server design needs the `build-mcp-server`, `build-mcp-app` and `build-mcpb` agent skills. Setting them up begins with adding the plugin marketplace:

```bash
/plugin marketplace add anthropics/claude-plugins-official
```

After that, one more command brings in the plugin that contains all three skills, `mcp-server-dev`:

```bash
/plugin install mcp-server-dev
```